**`ANTHROPIC_API_KEY` for the Claude Security GitHub Action**

`ANTHROPIC_API_KEY` is the repository secret that holds the Claude API key for the Claude Security GitHub Action, the CI form of the Claude Security plugin for Claude Code. The key is created in the Claude Console and saved under **Settings** → **Secrets and variables** → **Actions**. A standalone workspace for this job alone, with a monthly spend limit, is recommended over the Default Workspace. The key has to be scoped by selecting the workspace in its form: unscoped keys aren't limited to one workspace and fail the job (HTTP 400).